**Session-level status when an ask is pending**

`requires_action` is what a Claude Managed Agents (beta) multiagent session reports whenever one thread is waiting on that state and another is paused at `budget_reached`. A pending ask takes priority over the cap in the session-level report. The request behind it still needs your answer. Replying counts as a settle event, meaning an event that settles work already in progress, such as `user.tool_confirmation` or `user.custom_tool_result`, and the budget does not block it.